**`client.Beta.Messages.Create` as the entry point for compaction (Anthropic C# SDK)**

`client.Beta.Messages.Create(...)` is the method that sends a request to the beta Messages endpoint of the Claude API, and its result is a `BetaMessage`. Compaction, a beta context-management feature, is requested through this method. The parameters passed to it must carry the beta flag `compact-2026-01-12` in their `Betas` property.

```csharp
using Anthropic.Models.Beta.Messages;

var betaParams = new MessageCreateParams
{
    Model = "claude-opus-5-6",
    MaxTokens = 16000,
    Betas = ["compact-2026-01-12"],
    ContextManagement = new BetaContextManagementConfig
    {
        Edits = [new BetaCompact20260112Edit()],
    },
    Messages = messages,
};
BetaMessage resp = await client.Beta.Messages.Create(betaParams);
```

Here `messages` is the conversation history kept by the application.